**Q: Sections in the privacy-legal practice profile?**

There are ten. In Anthropic's claude-for-legal repository, the privacy-legal plugin's cold-start interview fills in a template called the "Privacy & Data Protection Practice Profile", and its sections run in this order:

1. Who we are
2. Who's using this
3. Available integrations
4. DPA playbook
5. Privacy policy commitments
6. PIA house style
7. DSAR process
8. Escalation
9. Seed documents
10. Outputs

DPA stands for data processing agreement, PIA for privacy impact assessment, and DSAR for data subject access request. The completed profile is written to `~/.claude/plugins/config/claude-for-legal/privacy-legal/CLAUDE.md`.